**Writing unit tests around automatic resuming. Besides the happy path, which outcomes should I mock?**

Mock two unfinished outcomes for the Claude SDK's automatic resuming of a Resumable Messages (beta) turn.

The first is a turn returned as it is. This happens when the turn reaches your limit or has no token. An incomplete block appears in `incomplete_content`, and `content` can be empty, so include a fixture with nothing in `content` to catch code that reads its first element blindly.

The second is a failed resuming request. The call returns that request's error and no token. With nothing to resume from, the correct behavior to assert is that your code starts the turn again.